Spotting clients out of tolerance, surfacing tax loss harvesting opportunities and reviewing an entire book of clients all depend on portfolio, performance, holdings and rebalancing data. In Claude for Financial Advisors, released by Anthropic, that data reaches Claude through the SS&C Black Diamond connector. The same connection lets an advisor have client reports, tasks and rebalance sessions generated, subject to that advisor's approval.